Every test is green after an insurance team moved its policy lookup helper into the main assistant, yet the claims lead wonders whether the claims specialist agent still receives the right policy number. Anthropic's single-agent-loop-kit treats that worry as a required check. After a fold, where a subagent is replaced by a skill and tools inside the main agent, its fold step says to read the chain tasks: every task that runs the folded subagent's work together with another agent's. The lead opens the trace, the record of the run, for each one, even if it passed. In each trace he checks that what one side found, such as the id, the date or the eligibility result, was actually used by the other side. The kit's reason is that a fold removes one handoff and can leave the handoffs around it worse.